A DevOps contractor setting up contracted rates on a client's Claude apps gateway started listing every spelling of Claude Sonnet 4.6 she could find: dated versions, regional Amazon Bedrock names, Google Cloud names. The list kept growing.

One row is enough. In a `pricing.overrides` row of `gateway.yaml`, the `model` field accepts two kinds of value. A built-in ID, such as `claude-sonnet-4-6`, covers every dated form, regional Amazon Bedrock form, or Google Cloud's Agent Platform form that the spend meter prices as that model.

Any other string, such as an alias or an inference-profile ARN, works as a direct match. It matches the ID the client sent or the string sent upstream, ignoring case. She can use the built-in ID for the general rate and reserve an ARN row for a specific inference profile.